**Our admins care about activity as well as tokens. Can the Claude Enterprise per-user report show how many calls or web searches each person made?**

Yes. Alongside token counts, every row from the legacy Get Per-User Token Usage endpoint (`GET /v1/organizations/analytics/user_usage_report`) has a `requests` count and a `server_tool_use` object:

```json
"requests": 128,
"server_tool_use": {
  "web_search_requests": 10
}
```

`requests` is the number of API requests in the row's scope, and it can be null, so handle that case. For sandbox or code-execution events it counts execution spans rather than HTTP requests, and those rows appear with `product: null`. `server_tool_use` covers server-side tool usage, and its `web_search_requests` field is the number of web searches made.